A junior analyst at a long-only fund has been asked for a one-page view of a company's last three years and wants to know which lines the finished page will show. She is using the tear-sheet skill in the S&P Global plugin, a partner-built plugin in Anthropic's `anthropics/financial-services` repository on GitHub. Its equity research template answers with the Financial Summary, a dense single table in millions of dollars ($M) whose three columns carry actual fiscal year labels.

The table has nine rows, in this order: Revenue, Revenue Growth %, Gross Margin %, EBITDA, EBITDA Margin %, Net Income, EPS (Diluted), Free Cash Flow and Net Debt. The historical financials query pulls four fiscal years but displays only three. The earliest year is used only to compute year-over-year growth for the first displayed column.